**Google tokens have no groups, so how can group-based roles work?** *Setting up single sign-on for self-hosted Claude Managed Agents. GitHub Actions workflows will call it later too.*

Use `groups_claim`, the issuer entry setting that tells the server which claim to read as groups. Google and GitHub Actions each have one `issuer_url` for all their customers, so the claim must carry values that only your own callers hold.

For Google, choose the subject:

```yaml
groups_claim: sub
```

For GitHub Actions, one suitable claim is the repository owner's ID:

```yaml
groups_claim: repository_owner_id
```

List each allowed value in quotes as a `group` under `roles`, without `*` or `?`, delete the other `roles` entries, and don't set `default_role`. Avoid `email` entirely, because a personal account can have a company address.